**Missing thinking blocks after tool results**

An agent built on the Claude API may show no thinking blocks on the turns where the application merely returns tool output, even though the developer chose a high setting. This is expected on models that support effort. Follow-up requests that do nothing beyond handling tool results are free to go without thinking, and no value of `output_config.effort` rules that out. A higher effort level increases how readily Claude thinks in general without forcing it on these turns.